**Q: I cleared the attestation on `oauth_conditional_access` in Security Center. Does it flip to Failed?**

It becomes Not attested (`not_attested`). On the claude.ai Security posture page, which is headed Security Center, `oauth_conditional_access` is a manual control: Anthropic cannot read the setting, so a person decides its result through an attestation, their recorded statement about the control. With none in effect, whether it was cleared or reached its end date, a manual control is rated Not attested.

Automatic controls behave differently. Once one has no attestation in effect, its result follows its check again: `passed` if the current value meets the recommended value and `failed` if it doesn't.